**Q: I'm fairly new to Claude plugins and saw one called Xata in the marketplace. What would I actually use it for?**

Xata is a plugin listed in the Claude marketplace for managing things that live in Xata. According to its listing, it covers five areas: Xata projects, Postgres branches, schemas, data, and platform resources. It does this work through the Xata MCP server. The listing describes the plugin in one sentence: "Manage Xata projects, Postgres branches, schemas, data, and platform resources through the Xata MCP server." If you want Claude to help with your Xata projects or their Postgres branches, this is the plugin meant for that. The marketplace page has an "Add to Claude" link.